Canopy's main content area is specified with a warm off-white background (#FAF9F6), 24px of padding and a maximum content width of 1400px, centered on large screens. Canopy is the JIRA-like project management app defined by a build plan in Anthropic's archived riv2025-long-horizon-coding-agent-demo repository. In the sidebar next to this area, the active item is highlighted with the accent color #D4A373 at 20% opacity.